A conference organizer's agent compares venues, caterers and hotel blocks, and its interim messages are posted to a team chat. They run to several paragraphs, while the planners want a single line they can scan between meetings. The developer's workaround cuts each message at a fixed length, sometimes mid-sentence.

Claude Sonnet 5 gives users regular updates during long agentic runs, and the prompt can shape them. When their length or contents are poorly calibrated to the use case, the fix has two parts: describe explicitly what an update should look like, and provide examples.

```text
Write each progress update as one line: what is finished, then what is next.
Example: "Compared four venues; checking caterer availability next."
Example: "Hotel quotes collected; drafting the shortlist next."
```

With the format described and demonstrated, the developer can test whether the truncation code is still needed.